`statuses[]`, the status filter of List Invites (`GET /v1/organizations/invites`) in the Claude API, is optional. When it is left out, the endpoint returns `pending`, `accepted` and `expired` invites alike. The default is therefore not limited to pending invites. A caller who wants only the pending ones has to request them explicitly, with a query string such as this one:

```
?statuses[]=pending
```